# Design note: storing and displaying local session transcripts

This note covers an archive fed by the Compliance API messages endpoint for local sessions, the conversations that Claude Enterprise users run on their own machines in products such as Cowork and Claude Code.

**Schema.** Each response splits into session metadata and messages. Keep one row per `session` envelope (`type` is `compliance_local_session`) with `id`, `organization_uuid`, `workspace_id`, `user`, `product_surface`, `created_at`, `updated_at`, and `tags`. Keep one row per `compliance_local_session_message` record from the paginated `data` array. The `next_page` field drives pagination.

**Handling.** The endpoint reconstructs prompts, assistant text, tool calls, and the text of tool results from captured Claude API calls and returns them as sent, apart from size truncation. A credential, URL, or piece of personal data in that content arrives without masking, so the archive counts as sensitive.

**The `truncated` flag.** The viewer shouldn't caption `truncated: true` as "text was too long," because the flag has other causes:

- An image, PDF, or other binary or structured block is swapped for a `text` block of the form `[<block type> content not shown]`, such as `[image content not shown]`, and that block is flagged.
- A `text` block that had citation metadata, such as source citations on an answer based on web search, keeps its text, loses the citations, and is flagged.

**Attachments.** The archive can't offer image or PDF downloads from this endpoint, since those blocks aren't returned. Connector text kept in a file is also absent from the connector call: its `input` has only a file reference, and a saved result has only the path and a brief preview. The viewer should present that preview as partial.